A prompt that says "Reason through this scheduling conflict" in place of "Think about this scheduling conflict" asks for the same work while avoiding one particular verb. "Consider" and "evaluate" serve equally as replacements to try. The swap is aimed at a specific model and setting: Claude Opus 4.5 running with thinking off, which shows a particular sensitivity to "think" and to the word's variants.